A name-only `allowedMcpServers` list in Claude Code contains `serverName` entries and nothing else.

```json
{ "allowedMcpServers": [{ "serverName": "github" }] }
```

It allows an HTTP MCP server named `github`, and it also allows a stdio server named `github` no matter which command that server runs, because the list places no restriction on commands. A server with a different name, such as `other`, is blocked unless it belongs to a group that skips the allowlist check.